**Q: Where does the `strict` key go: on the request, on the tool, or in the schema?**

It goes on the tool. In a Claude API tool definition, `"strict": true` is a top-level property at the same level as `name`, `description`, and `input_schema`:

```json
{
  "name": "get_weather",
  "description": "Get the current weather in a given location",
  "strict": true,
  "input_schema": {
    "type": "object",
    "properties": {"location": {"type": "string"}},
    "required": ["location"],
    "additionalProperties": false
  }
}
```

Placed there, it enables strict tool use for that tool, so Claude's inputs follow the schema on a supported model such as `claude-opus-5-6`. In the Python SDK you write it as `"strict": True`. The computer use and browser use toolset entries are exceptions: setting it on `computer_toolset_20260801` or `browser_toolset_20260801` gets the request rejected.